An automatic shutoff isn't permanent for a Claude Managed Agents (beta) webhook endpoint. Once the underlying problem is fixed, you can switch the endpoint on again in Console, except when a new endpoint has already replaced it. Expect no replay of the events emitted in the meantime. Knowing what to fix comes first, and the endpoint states the cause in machine-readable form in `disabled_reason`.